**First time using tools with the Claude API. In Anthropic's orchestration mode example the bash definition is a single line, so where's the part that actually executes commands?**

In your own program. Bash is an Anthropic-defined tool, and the Python example declares it with just a type and a name:

```python
BASH_TOOL = {"type": "bash_20250124", "name": "bash"}
```

That line goes into the request's tool list, as in the subagents' `tools=[BASH_TOOL, REPORT_TOOL]`. When a bash call comes back, the example's own handler function, `run_bash`, executes the command locally through `subprocess.run`. Be careful when you try it: the example has no sandbox, so each command runs with the permissions of the process that launched it. Custom tools in the same file, such as `Workflow`, differ in that they spell out a `description` and an `input_schema`.